**Worked example: a Claude Code setting that seems to do nothing**

Priya changes a value in her user-scope Claude Code settings, opens a project, and sees no difference. Problems like this usually come down to a file that didn't load, a file loaded from somewhere unexpected, or another file overriding the one she edited. She works through them in turn.

Her first step happens in the terminal, outside any session:

```bash
claude doctor
```

This prints installation and settings diagnostics, including any invalid settings files. It is read-only and doesn't start a session. Her file isn't reported as invalid. Had she wanted the full checkup with proposed fixes, she would have run `/doctor` inside a session instead.

Next she starts Claude Code and runs `/status`, which lists the active settings sources and shows whether managed settings are in effect. In her case they aren't, but project and local sources are active alongside her user settings.

That narrows it down. Claude Code merges settings from four scopes: managed, user, project and local. Managed settings apply first when they exist. Among the other three, the closer scope overrides the broader one: local, then project, then user. Priya finds the same key in the project settings, and that value wins over hers. Setting it in local scope would override both.

If no other scope had contained the key, she would have checked one more layer. Some settings can also be supplied through command-line flags or environment variables, which override as well. Another scope or an environment variable is the usual reason a setting appears not to apply.